Amara, a data journalist who maintains her newsroom's Claude Code plugin, wants to add an independent worker to it and asks what order the work should go in.

That worker is an agent, a subprocess that handles multi-step tasks autonomously. The agent-development skill in the plugin-dev toolkit (anthropics/claude-plugins-official) gives nine steps:

1. Define the agent's purpose and triggering conditions.
2. Choose AI-assisted or manual creation.
3. Create the `agents/agent-name.md` file.
4. Write frontmatter, the YAML header, with all required fields: `name`, `description`, `model` and `color`.
5. Write the system prompt, which defines the agent's behavior, following best practices.
6. Name 2-4 trigger scenarios in the description as prose, and detail them in a "When to invoke" body section.
7. Validate with `scripts/validate-agent.sh`.
8. Test triggering with real scenarios.
9. Document the agent in the plugin README.